**`./workshop demo` and `--show-prompt`**

`./workshop demo` runs the guided demo agent of the Agent SDK Workshop (`anthropics/agent-sdk-workshop`), which is built on the Claude Agent SDK for Python. The guided demo is the workshop's first part: one agent, run in four stages. Adding the `--show-prompt` flag shows the full context that the SDK is sending to the model.

```bash
./workshop demo
./workshop demo --show-prompt
```

On Windows, both commands take a `python` prefix, as in `python workshop demo`.